Writing code in a language other than Python was outside the scope of the first Claude Platform tool for running code, since that tool was limited to Python. The limit changed on September 2, 2025. A beta replacement launched that day offered Bash command execution and direct file manipulation capabilities, with writing code in other languages among them. Anthropic released it as v2 of the code execution tool.